A session in the Claude Managed Agents beta can receive a new MCP server after creation, through `sessions.update()` while it is `idle`, but it cannot receive a vault that way. Vaults, which a session references for MCP credentials, are attached only when the session is created. Trying later fails even though the SDK's update method has a matching parameter: the API answers "Not yet supported". The create-only field in question is `vault_ids`.